**`RBACGroups.New` and `RBACGroups.Update` (Anthropic Go SDK, beta)**

`client.Beta.Organization.RBACGroups.New` creates an RBAC (role-based access control) group from an `anthropic.BetaOrganizationRBACGroupNewParams` body by sending POST /v1/organizations/rbac_groups. `client.Beta.Organization.RBACGroups.Update` changes an existing group: it takes the `rbacGroupID` string and an `anthropic.BetaOrganizationRBACGroupUpdateParams` body and sends POST /v1/organizations/rbac_groups/{rbac_group_id}. Each of these beta methods in the Anthropic Go SDK returns `(*anthropic.BetaRBACGroup, error)`.

```go
var newBody anthropic.BetaOrganizationRBACGroupNewParams
group, err := client.Beta.Organization.RBACGroups.New(ctx, newBody)

var updateBody anthropic.BetaOrganizationRBACGroupUpdateParams
group, err = client.Beta.Organization.RBACGroups.Update(ctx, rbacGroupID, updateBody)
```